**The `betas` argument on an explicit self-paid request**

`betas` is the Python SDK argument that sends beta headers from `client.beta.messages.create`. In Linked billing (Claude Platform OAuth, beta), it accompanies a `billing_policy` that declares the operator as the payer:

```python
import anthropic

client = anthropic.Anthropic()

message = client.beta.messages.create(
    model="claude-opus-5-6",
    max_tokens=1024,
    messages=[{"role": "user", "content": "Hello, Claude"}],
    betas=["user-profiles-billing-2026-10-01"],
    user_profile_id="uprof_01HV9Z",
    billing_policy={"type": "billing_policy", "bill_to": "self"},
)
```

`user_profile_id` still names the customer's profile. For an organization that Anthropic has limited to billing customers, the Claude API answers with `linked_billing_required`.